A homework-help service records prompts and replies in its traces. A developer adds a per-chat label by passing `with_options()` a dictionary containing only that label, and the prompt text disappears from the labelled requests.

In the Anthropic Python SDK, `with_options()` returns a copy of the client and replaces the whole `open_telemetry` option, the dictionary of OpenTelemetry settings. It does not merge, so the copy lost the content mode setting that included prompts. To set `conversation_id`, which links calls into one conversation, she starts from `client.open_telemetry` and adds the key:

```python
message = client.with_options(
    open_telemetry={**client.open_telemetry, "conversation_id": "conv_42"}
).messages.create(
    model="claude-opus-5-6",
    max_tokens=1024,
    messages=[{"role": "user", "content": "Hello, Claude"}],
)
```

Unpacking with `**` carries the client's existing settings into the copy alongside the ID.